**What's a `drun_` ID, and how is it different from a session ID?**

A `drun_` ID identifies a deployment run, the record that Claude Managed Agents (beta) writes for every trigger attempt of a deployment, whether or not the attempt succeeds. A session exists only if the trigger managed to create one, so run records let you audit failures independently of the session lifecycle.

On a successful run, `session_id` points to the created session, which you follow through the event stream or webhooks as usual. On a failed run, you get an `error` object instead, and its `type` explains why session creation was rejected, for example `environment_archived_error`.